**Listing must-have content when converting a session into a Skill**

When a working session has surfaced details worth keeping, a developer can tell Claude exactly which ones to carry over. Following a BigQuery analysis, those details might be the table schemas, the naming conventions and the rule that test accounts get filtered out. Naming them in the prompt, alongside "Create a Skill that captures this BigQuery analysis pattern we just used," is how the developer asks Claude A, the authoring instance, to produce the Agent Skill.